To stop restating your project's conventions, commands and constraints each time you launch Claude Code, write them in a markdown file that Claude loads on its own whenever a session starts. Running `/init` has Claude explore the codebase and produce a starter version, and `/memory` opens the ones in scope for viewing or editing. Placed in the project root, the home directory or a subfolder, this file is named `CLAUDE.md`.